**A shell runbook that waits for an operator's approval**

An operations engineer's Bash script walks through server maintenance with Claude, saving each request body to `last_request.json`. Approvals take several minutes, and the engineer wants the conversation to stay cheap to resume without adding an SDK.

A cURL keep-alive request refreshes Claude's 5-minute prompt cache by replaying the saved body. `jq` sets `max_tokens` to 0 and deletes `stream`, because a `max_tokens: 0` request cannot stream:

```bash
jq '.max_tokens = 0 | del(.stream)' last_request.json | \
  curl https://api.anthropic.com/v1/messages \
    -H "x-api-key: $ANTHROPIC_API_KEY" \
    -H "anthropic-version: 2026-10-21" \
    -H "content-type: application/json" \
    --data-binary @-
```

Send the same headers as the original request, adding any `anthropic-beta` header it used; without it, beta-gated fields in the body are rejected. Run the command within 4 minutes of the previous request's start, then every 4 minutes until the operator answers or the session ends.